AddResource is the Claude Managed Agents (beta) operation that attaches a resource to an existing session. It handles two resource types, `file` and `github_repository`.

```
POST /v1/sessions/{session_id}/resources
```

Its SDK method is called `add`, not `create`: `client.beta.sessions.resources.add` in Python and TypeScript, and `client.Beta.Sessions.Resources.Add` in Go. Self-hosted environments reject both of these resource types.